**Key reordering and other review-proof cache bugs**

Key reordering, where a library emits JSON keys or fields in a different order, is one of the prompt-cache bugs on the Claude API that code review tends to miss. Nondeterministic serialization belongs to the same class, as does a value that stays constant inside one request but differs in the next. Each alters the bytes of the cached prefix while the code looks sound. Logging real consecutive request payloads and diffing them exposes all three, because the comparison works on what was actually sent.